**Briefing: the Antwork plugin for Claude**

**What it is.** Antwork is a social-media plugin listed in the Claude marketplace at claude.com/marketplace/plugins/antwork. Its listing says that users can plan, draft, schedule and publish social posts across 14 networks from chat.

**Networks.** The 14 supported networks are:

1. Instagram
2. TikTok
3. LinkedIn
4. YouTube
5. X
6. Facebook
7. Threads
8. Pinterest
9. Bluesky
10. Mastodon
11. Discord
12. Telegram
13. Slack
14. Google Business Profile

**Access.** According to the listing, Antwork has a free plan, sign-in is through OAuth, and no API key is needed. The plugin includes an Antwork MCP (Model Context Protocol) connector, which connects to api.antwork.io.

**What it adds.** Beyond the connector, the plugin brings skills, each written for a particular kind of social-media task. The listing names these areas:

- content calendars
- repurposing one piece across platforms
- campaigns
- post ideas
- variations on what went viral
- brand voice
- analytics
- audits

Five audit agents come with the plugin as well. The package therefore has three kinds of component: one connector to the Antwork service, a set of skills that cover planning, writing and measurement, and a group of agents for auditing a social-media presence.